An engine review of a whole tournament takes a chess-training app many minutes, and the tool reports after each batch of games. The developer wonders whether a progress report should end Claude's pause with different words than the finished review does.

One wording covers both. With async tools on the Claude Messages API, the application answers a `wait` call and puts late results (further `tool_result` blocks for an earlier call) in the same message. When that message carries a late result, running or final, Anthropic recommends `A result arrived.` as the answer's `content`:

```json
[
  { "type": "tool_result", "tool_use_id": "toolu_02", "content": "A result arrived." },
  { "type": "tool_result", "tool_use_id": "toolu_01", "status": "running", "content": "Job rev-3: 20 of 60 games analyzed." }
]
```

The first block answers `wait`, and the second is a late result that leaves the review running. The API doesn't check the wording. Its purpose is to tell Claude how the wait ended.